**How to set up a Claude on-call agent modeled on Anthropic's**

These steps follow Sachin Malhotra's August 18, 2026 account of how Anthropic's Continuous Integration (CI) team uses Claude Tag, which puts Claude in Slack, to respond to CI/CD failures.

1. **Check the plan.** A Claude Team or Claude Enterprise plan is required.
2. **Add Claude to the on-call channel.** The organization owner does this through Claude Tag.
3. **Connect it.** The organization owner also helps link Claude in that channel to the appropriate connectors and the GitHub repo, and sets up Claude Code Remote.
4. **Give the first instruction.** Add Claude to the incident channel and tell it to monitor for incidents and immediately triage.

Three practices from Anthropic's team bear on what comes afterward.

*Decide how far Claude goes in resolving incidents.* Malhotra said the answer differs from team to team. Apart from feature-flag rollouts, Claude Tag most often helps his team by providing a pull request for the on-call engineer to review, merge and deploy. It also says when sections of the Kubernetes cluster should be drained or cordoned off and, in the rare case of a demand surge, explains how to scale up infrastructure.

*Promote recurring lessons.* Claude logs resolved incidents in a file called lessons.md. If one pattern turns up there enough times, the team moves it into the investigation skill, the instructions that guide Claude's troubleshooting.

*Expect to revise reports.* The team iterated several times on the format used by ci-weather, its status-reporting agent. Claude can produce a status-report skill in one shot, Malhotra said, but readability comes from team-specific taste: "It's human communication, not plumbing."